Automated testing and validation is among the code modernization uses Anthropic lists for Claude Code. Anthropic says Claude Code can create unit tests, which check individual pieces of code, for code that has been refactored. It can also identify missing test coverage and help write regression tests, which check that existing behavior still works after changes.